The `termination-review` skill in Anthropic's employment-legal plugin matches its memo to the format of the seed termination memos referenced in the plugin config. If there are none, it uses a default template that opens with the work-product header. The template's parts are Bottom line, High-risk flags with an escalation line, Jurisdiction requirements, Severance and release, Documentation, Go / No-go, and Checklist for term day. The Go / No-go call takes one of three values:

```markdown
### Go / No-go

[Clear to proceed | Proceed with changes below | Hold — escalation pending]
```